`max_iterations` is an optional Number under `initial_events.user_define_outcome` in the `anthropic_beta_deployment` resource of the Anthropic Terraform provider. A `user_define_outcome` event describes what the agent should produce and how it is graded, and `max_iterations` sets how many eval→revision cycles run before giving up. The default is 3 and the maximum is 20.

```terraform
user_define_outcome = {
  description    = "A report.md of yesterday's orders."
  max_iterations = 10
}
```